# Worked example: reading a Claude Code Review configuration change

A team wants to know what changed in its Claude Code Review settings. The Claude Compliance API's `GET /v1/compliance/activities` returns this activity, shown as an excerpt with illustrative values:

```json
{
  "type": "claude_code_review_config_updated",
  "enabled": true,
  "previous_enabled": true,
  "review_level": "high",
  "repo_monthly_limit_usd_cents": 25000,
  "previous_repo_monthly_limit_usd_cents": 10000,
  "show_tips": false,
  "previous_show_tips": true
}
```

**On or off.** This activity type records Code Review configuration being enabled or disabled for an organization. `enabled` is a required boolean, and here review stayed on. The optional settings are `environment_id`, `model`, `per_review_limit_usd`, `repo_monthly_limit_usd_cents`, `review_level`, `show_tips` and `verification_enabled`. Each has a `previous_` counterpart holding its value before the change, as does `enabled`.

**Review level.** "low" is Quick, "medium" is Standard and "high" is Deep, so the organization is now on Deep. Repositories without a level of their own use it. Suppose the full activity has no `previous_review_level`. That field is absent when no configuration existed or no level was set. Since `previous_enabled` is present, a configuration did exist, so no level had been set, and with no level the default, Standard, applies.

**Spend.** The monthly figure is a number in US cents: the default rose from $100 to $250 for each repository that lacks its own limit. `per_review_limit_usd` differs in type and unit, being a string in USD.

**Tips.** Tip-style pull-request comments went from enabled to disabled.